**Gateway version needed for spend limits to reflect longer caching**

Claude Code v2.1.286 on the gateway server is the minimum for Claude apps gateway spend limits to account for the price difference between cache TTLs. An older server doesn't count the higher rate. The difference exists because writing to the prompt cache with the one-hour TTL is more expensive than writing with the five-minute default, which matters once a policy sets `promptCacheTtl: 1h`.